**Worked example: three Claude Cowork sessions for an operations team**

A team lead is introducing Claude Cowork to colleagues who already use Chat well. She doesn't reuse her Chat course as it is. Anthropic's AI Fluency Index shows that fluency has a shared structure across Chat, Claude Code and Claude Cowork, but that each product has its own entry point, a signature move: the gateway behavior that most reliably lifts the other fluency indicators. For Cowork that move is clarifying the goal, a brief that names what you need before Claude executes, so she teaches it first. Her three sessions follow Anthropic's durability levels, and each ends with a Discernment check, a question that evaluates what Claude produced.

**Session one, Basic.** The topics are the initial prompt, model selection, embedded questions and output review. Each person writes a self-contained prompt for a report and checks what came back. Before anyone uses the report, the lead asks, "What would make it wrong?"

**Session two, Middle.** The group moves to connectors, plugins and skills, with the aim of shaping a repeatable fetch-or-produce pattern. One colleague sets up a connector to gather material for the report. The closing question is whether the connector pulled what was actually needed or just what was easy to find.

**Session three, Lasting.** The team covers scheduled workflows and multi-step automations, which shape work that runs without them. The report becomes a scheduled workflow. The lead's check here is one that the team will keep asking later: when did we last verify that this workflow still produces good work?